**A colleague claims our agent can only read from the hosts we allow. True?**

That's mistaken. A Claude Managed Agents (beta) environment decides access host by host and ignores what kind of operation is sent. Once a host is reachable, the sandbox can send it anything, a `git push` or a package publish included, using whatever credential the command carries. Go's module services such as `proxy.golang.org` are the exception, since they accept only some `GET` and `HEAD` requests.

This matters when the agent handles untrusted input. Prompt injection, meaning instructions planted in content the agent reads, can sit in repository files, fetched web content or third-party tool output, and it could use an allowed host to copy files out of the sandbox.